**`io.modelcontextprotocol/clientCapabilities`**

`io.modelcontextprotocol/clientCapabilities` is the object that a Model Context Protocol (MCP) client sends in the `_meta` of each request. Its `extensions` field is where the client declares support for an extension. Written as a path, the location is:

```text
_meta["io.modelcontextprotocol/clientCapabilities"].extensions
```

The declaration travels with every request. Since MCP extensions are always opt-in, the client uses an extension only if the server has also declared support for it in its own `extensions`.